**Q: From older experience I expect to have to push Claude to use subagents at all. Still true on Claude Opus 4.6 and Claude Opus 5?**

On those two models, watch for the opposite. Claude Opus 4.6 leans strongly toward subagents, the specialized helpers it can delegate work to, and may spawn them where a simpler, direct route would suffice. A typical case is code exploration: it might launch subagents when one direct grep call would be faster and enough. Claude Opus 5 likewise hands work to subagents more readily than prior models did.

Claude's latest models delegate without explicit instruction once subagent tools are defined. If delegation becomes excessive, state in the prompt when subagents are warranted and when Claude should work directly.